The Zoom Canvas listing on the Claude marketplace says that users just describe what they need to Claude. To show the range of that work, it names two example uses: updating project plans and sharing team content. The listing's own sentence reads, "From updating project plans to sharing team content, just describe what you need and keep work moving."